After a week of trial runs, the developer of a trivia-night question generator counts several hundred test conversations with its GitHub-connected agent. He figures they will clear out on their own, as he imagines one-off requests would.

They stay. In Claude Managed Agents, sessions are stateful resources, and their transcripts persist until you delete them. That holds for sessions that use the beta MCP connector, the feature that links an agent to Model Context Protocol (MCP) servers such as GitHub's. To be rid of the test transcripts, he has to delete them himself, and it makes sense to build that step into his test routine. The MCP connector is also not eligible for zero data retention (ZDR). One exception exists, self-hosted Managed Agents under Legacy ZDR, and it is the only one.